An operations lead at a design agency on a Claude Team plan can see how often people use Claude, yet has no idea whether they find it useful. Her last attempt, an emailed form, drew four replies.

The Surveys feature is built for this. In Claude's Analytics settings for Team and Enterprise organizations, Analytics > Surveys lets her ask users short questions inside the product about what they're getting out of Claude, then review the aggregated answers. Each survey appears to users as a small card in Cowork or chat, so people meet the question where they already work. As an Owner, she opens Analytics by clicking her initials in the lower left corner, selecting Analytics from the menu, and choosing Surveys.